"The AI investment firm", Anthropic's guide for investment and trading firms, says that firms adopting AI add roles they didn't need before. One example is the embedded AI engineer, who sits with the investment teams and builds agents for the work that analysts want to hand off. The guide also mentions owners for the skills that Claude follows and for the evals, or evaluations, that test Claude's work.